For rate limits, the error envelope, or pagination and offset caps in the PagerDuty API, the place to look within the claude-tag-plugins `pagerduty-api` skill is SKILL.md. The same file covers the `From:` header on mutations, the `{"id","type":"<x>_reference"}` body wrappers, and bracket array params together with curl `-g`. The skill's endpoint reference, `references/api.md`, points there for these topics, naming operation 5 plus the Pagination, Rate limits and Error handling parts.